"The setup screens are all filled in, so can we switch it on?" The question comes from the product lead of a construction-bid tracker whose agents run on self-hosted Claude Managed Agents. A Keycloak realm will accept the workload authorization grants that the deployment signs.

The answer is not yet. Before use, the tests for accepting grants have to be run, and that includes the tests of the deployment's operator. Two of them take a particular form with Keycloak:

* In the operator's scope test, the added scope is `roles`, and it must get `invalid_scope`. During setup, `roles` was removed from the client scopes of the deployment's client.
* The test with another audience is covered by changing the MCP server's URL in every scope's mapper. The session's deployment log must then have `did not accept`.

A failed test means fixing that check and repeating every test.